**`CronCreate` in a Claude Code subagent's `tools` list**

`CronCreate` is one of the tools that background subagents drop. Claude Code subagents run in the background by default, with a smaller built-in tool set, so the zero-tools error reports such an entry as not available to subagents. One fix is removing the entry. To keep the tool, let Claude wait for the subagent, because a subagent Claude waits for runs in the foreground. If the definition sets `background: true`, remove that field first, since it keeps the subagent in the background.